**Q: I'm building a Zoom integration with Claude and keep hitting API errors. Is there a lookup for them somewhere in Anthropic's plugin repos?**

Yes. Anthropic's GitHub repository `anthropics/knowledge-work-plugins` contains a partner-built Zoom plugin, a Claude plugin for planning, building and debugging Zoom integrations. Its `rest-api` skill includes a troubleshooting file at `partner-built/zoom-plugin/skills/rest-api/troubleshooting/common-errors.md`. The file describes itself as a "Complete reference for Zoom REST API error codes, HTTP status codes, and solutions." It has tables of HTTP statuses grouped into 2XX success, 4XX client errors and 5XX server errors, a table of Zoom's own numeric error codes, and detailed scenarios, such as an expired token or missing scopes, each with a suggested fix.